Which uploads take up the most room? A game studio keeps design documents and concept art on Claude Platform for its internal lore assistant, and a developer has been tracking names and sizes by hand in a spreadsheet.

The Files API, which stores files for use in Messages API requests, already reports this. In the Python SDK, every file object from `client.files.list()` exposes `id`, `filename` and `size_bytes`, so a ranking takes a few lines:

```python
import anthropic

client = anthropic.Anthropic()

files = [f for f in client.files.list()]
for f in sorted(files, key=lambda f: f.size_bytes, reverse=True)[:10]:
    print(f"{f.id}: {f.filename} ({f.size_bytes} bytes)")
```

Iterating the result directly covers all pages, whereas `.data` gives only the first. The sizes can be compared with the total storage limit of 1 TB per organization. No beta header is needed with SDK 0.124.0 or later. The Files API is not offered on Amazon Bedrock or Google Vertex AI.